# Worked example: predicting models for a Microsoft Foundry team using Claude Code

A team runs Claude Code on Microsoft Foundry without pinning models. One laptop has v2.1.332 and another has v2.1.354. The lead wants to know which model each alias (a short name such as `sonnet`) selects.

**Step 1: the v2.1.332 laptop.** That release changed `sonnet` to Sonnet 5.5 on Microsoft Foundry and on Google Cloud's Agent Platform, and to Sonnet 5 on Mantle alone. On Foundry it also made `opus` resolve to Opus 5.5 and `default` resolve to Sonnet 5.5. This laptop therefore had an Opus model behind `opus` but a Sonnet model as its default.

**Step 2: the v2.1.354 laptop.** Here `opus` became Opus 5.6 and `sonnet` became Sonnet 5.6. The `default` model changed to Sonnet 5.6 wherever it had been Sonnet 5.5, and Foundry was such a case. The same release moved an Opus default to Opus 5.6 on providers where `opus` resolved to it, if the account could use that model, but Foundry's default was a Sonnet model.

**Step 3: `haiku`.** In versions before v2.1.154 this alias was Haiku 4.5 on every provider. Claude Code v2.1.293 changed it to Haiku 5.5 on the Anthropic API, and that change named no other provider, so it is not a reason to expect Haiku 5.5 on Foundry.

| Alias on Foundry | v2.1.332 | v2.1.354 |
| :- | :- | :- |
| `opus` | Opus 5.5 | Opus 5.6 |
| `sonnet` | Sonnet 5.5 | Sonnet 5.6 |
| `default` | Sonnet 5.5 | Sonnet 5.6 |

Running `/status` in a session shows which model it is on.